A user receiving a completed earnings update also gets a short summary. It labels the result BEAT, INLINE or MISS and gives the revenue and EPS variances, then three key takeaways. Updated FY revenue and EPS estimates appear with their prior values and percentage change. The rating is marked MAINTAINED, RAISED or LOWERED, and the price target is shown with its prior value and percentage upside. The heading reads "[Company] Q[X] [Year] Earnings Update Complete". This is the summary template of the earnings-analysis skill in the anthropics/financial-services repository from Anthropic.